**Q: Thinking plus tools on the Claude API: any special rules beyond passing blocks back?**

A: Yes, two further areas have rules. One is tool choice. Combining thinking with tool use on the Claude API brings rules about it, so review how your requests handle tool choice before you add thinking. The other is changes made during a turn. If your code alters anything while a turn in the tool loop is still in progress, check the documented rules for such changes first. Anthropic's reference on thinking with tool use sets out both topics, next to the blocks to send back and where thinking appears in the loop. An existing tool loop written without thinking should be reviewed on both points.